**A makerspace with a drawer full of cables**

At a community makerspace, a volunteer has hooked an AI helper to the 3D-printer queue, the membership calendar and the parts list, each through its own improvised script. A laser-cutter log is next, and he wants a common way in.

Model Context Protocol (MCP) addresses this. It is an open protocol that standardizes how applications provide context to large language models. The usual comparison is a USB-C port for AI applications: one unified way to connect AI models to different data sources and tools. With MCP, an AI system reaches external resources in a standardized manner and maintains consistent context across interactions.

If the helper runs on the Claude API, the MCP connector, a beta feature, can connect to MCP servers directly from the Messages API. The protocol itself is documented at modelcontextprotocol.io.